Base64-only input, a 5 MB cap on each encoded image, and a lower total request size for Messages API calls: an AWS developer who meets these conditions when sending images to Claude is using Amazon Bedrock or Amazon Bedrock (bedrock-runtime). They are not a property of AWS as a whole. A third offering there has none of those notes and provides vision through the Messages API and Claude Managed Agents just as the Claude API does. It is called Claude Platform on AWS.